**What repository-committed skills are good for**

Committing Claude Code skills to a Git repository, in its `.claude/skills` directory, suits three kinds of skills in particular: team coding standards, project-specific workflows, and skills that reference the structure of the codebase. Everyone who clones the repository gets them automatically. Skills that aren't too project-specific and could help people beyond the immediate team fit better in a Claude Code plugin.